Reaching out again to a person the business owner has already burned does more harm than staying silent. A later outreach run can avoid that mistake only if it knows which sequences ended and why, whether through a reply, a request to be removed, a hard bounce, or four messages without engagement. That is the purpose of the instruction "Record every stop reason," which Anthropic's Small Business plugin gives in its outreach-composer skill.